`workspace_id` in a federation profile is where `ant`, the Anthropic CLI, gets the workspace ID for a Workload Identity Federation exchange. Federation is the authentication method for non-interactive Claude API workloads such as CI, servers and containers. When a federation rule needs a workspace ID, set `workspace_id` in that profile and set `ANTHROPIC_PROFILE` to the profile's name. The `ANTHROPIC_WORKSPACE_ID` variable is not enough alone: without a profile, `ant` doesn't pass it into the exchange.